Quotes at a 3D-printing service are built by Claude through a pricing tool, and the developer tries to parse every incoming chunk of the tool's arguments as JSON to catch bad values early.

Those chunks are pieces of a larger value. When a tool has `eager_input_streaming: true`, the TypeScript SDK's beta streaming tool runner delivers its arguments as `input_json_delta` events while they are generated, with the fragment in `event.delta.partial_json`. They suit live display:

```typescript
if (event.type === "content_block_delta" && event.delta.type === "input_json_delta") {
  process.stdout.write(event.delta.partial_json);
}
```

The SDK parses the whole input once the tool's content block closes. For a tool defined with `betaZodTool`, the runner then validates it against the Zod schema and skips `run()` if validation fails. A JSON-Schema tool made with `betaTool()` gets no runtime validation, so its `run` must check the input. JSON that cannot be parsed at all rejects the `for await` loop.